Re-authorizing a claude.ai connector does nothing to repair your login once claude.ai has rejected your session token. For that reason, Claude Code leaves the connector unflagged when a `401` has this cause, even though `401 Unauthorized` otherwise marks a remote Model Context Protocol (MCP) server as needing authentication. In place of the flag, Claude Code displays the session-token-rejected state.